Among the features that worked with Claude Fable 5.2 (`claude-fable-5-2`) from its launch day, November 9, 2026, one is a research preview: Dreams. A developer who wants to know whether Claude Fable 5.2 is a supported model for Dreams can treat the answer as yes from that date onward. Adding the model did not change the status of Dreams, which was still labeled a research preview.